Panther selected Claude for its security monitoring platform after evaluating multiple AI models. Founder Jack Naglieri explained the choice in Anthropic's case study: "We selected Claude for its unmatched creativity and reasoning abilities in security rule writing, alert triage, and analysis." He added that the model's contextual understanding and its ability to process complex security scenarios stood out during the evaluation. The model he named for Panther's more sophisticated analysis was Claude 3.5 Sonnet.